`/draft-content` is a command in the Marketing plugin for Claude. It drafts six kinds of material: blog posts, social media, email newsletters, landing pages, press releases and case studies. The drafts come with channel-specific formatting and with recommendations for SEO, which is short for search engine optimization. The plugin's listing suggests using it when writing any marketing content.